A `status` of `failed_check_accepted_risk` from the Compliance API's Security posture endpoint pairs with a stored `accepted_risk` value. So when `directory_sync_enabled` comes back with that status, `in_force`, and an `attested_at` equal to the `created_at` of your stored `attested` activity carrying `accepted_risk`, the daily check's verdict is Match under row 1 of its decision table. A `descriptive` entry never reaches the table. If `allowed_invite_domains` is `descriptive` with a `null` `attestation` and no stored activity, it is set aside, and the rule that does this is S4.